**Q: How do I kick off Zoom's real-time media streams for a meeting from code?**

According to the RTMS bot example in the Zoom plugin, a partner-built Claude plugin in anthropics/knowledge-work-plugins, you send a POST request to the meeting's `rtms` endpoint. RTMS stands for Real-Time Media Streams. The request carries a Bearer access token and a JSON body:

```bash
curl -X POST "https://api.zoom.us/v2/meetings/{meetingId}/rtms" \
  -H "Authorization: Bearer YOUR_ACCESS_TOKEN" \
  -H "Content-Type: application/json" \
  -d '{
    "type": "meeting"
  }'
```

The response holds an `rtms_id` and a `status` of `"starting"`:

```json
{
  "rtms_id": "abc123def456",
  "status": "starting"
}
```

This API trigger is optional, because RTMS can also be started manually from the Zoom client.